Graders, as Anthropic's forward deployed engineers recommend building them, are an agent's acceptance criteria turned into scoring for its evals. They take two forms. Code-based checks apply where an answer can be matched. For judgment calls, a model scores the output against a rubric drafted by subject matter experts (SMEs), and SMEs review a sample. The engineers typically weight graders by what an error costs, and they note that in most regulated workflows a missed error matters far more than a false alarm.